**The tool that runs a command affects auto-allow prompts**

If sandboxed commands keep asking for approval in Claude Code despite auto-allow being on, check which tool Claude used to run them. The no-prompt approval that auto-allow gives applies to most sandboxed commands from the Bash tool. Commands from the PowerShell tool remain ones that Claude Code may prompt for or block. For the Monitor tool the exception is narrower and covers only some of its commands.